**Q: Our sales team would love a copy of Anthropic's EFS eligibility list for prospecting. Any problem with passing it along?**

Yes, that use isn't allowed. The eligibility list for Enterprise Frontier Safeguards (EFS) is confidential under your platform's Agreement with Anthropic, and two limits apply.

The first limit is purpose: use the list only to check whether a customer is eligible. Looking for sales prospects falls outside that purpose. The second is audience: share it only with people inside your organization who need to see it in order to do the eligibility check. That rules out colleagues with no part in that work, as well as anyone outside your organization, customers included.